Copying files one at a time out of a sample retail project is how a musical instrument dealer's developer has been trying to build a shopping assistant. Every copied piece still assumes the sample's fictional data, and connecting it to the dealer's real catalog is slow work.

Claude for commerce, the open-source blueprint that sample came from, ships with a Claude Code plugin for this job. The plugin treats the cloned repository as its reference and builds a commerce agent against the developer's own systems.

To use it, the developer keeps a clone of github.com/anthropics/commerce-agents, follows the installation instructions in the repository README, and works through the plugin's commands in Claude Code, beginning with `/scaffold-commerce-agent`. The blueprint is a reference implementation to fork and adapt; Anthropic does not offer it as a supported product or hosted service.